`GetUserByUserID(userId)` looks up a Zoom meeting participant by user ID. In the Zoom plugin's raw video capture guide for the Windows Meeting SDK, it is called on `participantsCtrl`, the meeting's participants controller, and returns an `IUserInfo*`. After checking that pointer, the example calls `GetUserName()` on it, which gives a `const wchar_t*` wide string, and prints it with `std::wcout`.

```cpp
IUserInfo* userInfo = participantsCtrl->GetUserByUserID(userId);
if (userInfo) {
    const wchar_t* userName = userInfo->GetUserName();
    std::wcout << L"[VIDEO] User name: " << userName << std::endl;
}
```